After a week of field visits, an agricultural adviser named Tobias has a pile of scrappy notes, a yield table that needs new numbers, and no memory of where last season's report is filed. All of his team's material lives in Superhuman Docs.

The Superhuman Docs plugin in the Claude marketplace addresses each of these problems, according to its listing. It lets users turn rough notes into polished, shareable write-ups, which suits his field notes. It lets them update existing tables and charts without leaving the conversation, so the yield figures can be changed from the chat with Claude. It lets them search their content directly from Claude without digging through their workspace, which is how he could find the old report. The listing also says users can create new docs and tables from simple descriptions, so Tobias could describe a tracker in a sentence to have it made.